**Work items in a `self_hosted` environment**

A work item is what a session becomes when it targets a `self_hosted` environment in Claude Managed Agents (beta). Its life has three stages:

1. Anthropic places the new session in the environment's queue as a work item.
2. Your environment worker, a process on your infrastructure, claims the item and downloads the agent's skills and the session's memory stores.
3. Claude, running on Anthropic's side, requests tool calls. The worker executes each one locally and posts its result back to Anthropic.